**Do Claude Code and the Claude app time out MCP tools the same way?**

No, they measure different things. Claude Code limits the time between progress updates, the short messages in which a tool says how far along it is. Each update gives the tool more time, so a 12-minute job can finish if it reports about once a minute. The default allowed gap is five minutes over HTTP and 30 minutes over stdio.

The Claude app limits the total time of a tool call instead. For a remote MCP server, that limit is four minutes on the web and desktop, so progress updates aren't enough to keep a long call running. There, long work has to be split into several shorter tool calls.